**Showing a look instead of explaining it**

Marcus, a partner at an architecture practice, keeps typing adjectives such as "airy", "confident" and "a bit editorial" to explain how his proposal slides should feel. He knows exactly what he wants, because last spring's winning pitch had it, but words do not capture it.

Claude can take that earlier deck as a style reference. When someone asks Claude for a presentation with a particular look and already has a past deck with that look, sharing the file works better than describing the style.

Marcus uploads the old PPTX file along with his request:

```
Create a proposal deck for the library renovation. Use the attached past deck as a style reference.
```

He can add the firm's logo as well, so that Claude extracts the brand colors. He then treats the result as a draft and refines it through feedback.